**A departing co-founder tries to take himself off the team**

Victor is leaving the agency he co-founded. On his last afternoon he tidies up its Claude Team organization, removing two former interns and then attempting to remove his own account, which he can't do.

On Claude Team and Enterprise plans, removing a member takes three steps: go to Organization settings > Members, click the menu button to the right of the member, and select "Remove from team." That worked for the interns. Victor is an Owner, though, and Owners and Primary Owners can't remove themselves. Another Primary Owner or Owner must remove him, so he asks his business partner, who holds one of those roles.

Timing matters on a Team plan. Once the plan is cancelled, the option to remove members from Organization settings > Members is no longer available.